**Q: I have full access to our plugins repo on GitHub, yet it doesn't show up when I try to connect it as our Claude organization's marketplace. Isn't my own login enough?**

No. The Claude GitHub App has to be installed in that repository before you can connect it as an organization plugin marketplace on a Claude Team or Enterprise plan.

Two credentials are involved. Your personal GitHub token is checked first, to confirm that you have access. The sync itself then runs on the GitHub App installation token, so your personal access doesn't replace the app. Install the Claude GitHub App in the repository and try connecting again.